Streamable HTTP is the transport that MCP implementations should move to if they still run on the older HTTP-based option. That older option is HTTP+SSE. Its deprecation dates back to protocol version `2025-03-26`, and the Model Context Protocol specification revision 2026-07-28 formally placed it in the Deprecated state of the feature lifecycle policy (SEP-2596), which puts it on the path to removal.